Async tools can't be used in a Claude Message Batches API request. The term covers two things: the wait tool, and the `status` field on a `tool_result`. The Message Batches API processes Messages API requests asynchronously and does support tools in general, so the exclusion concerns these async forms and leaves ordinary tool use available inside a batch.